Before adopting a timer prompt, the finance lead at a genealogy research startup asks whether Anthropic's dollar figures would match their bill. The answer depends on how those costs were priced.

In Anthropic's tests of the elapsed-time clock (a marker like `[elapsed 252s]` plus a time-matters sentence), costs cover model tokens only, at Claude Opus 5.5 public list prices; the harness's tools added no charges. Prompt caching was billed as if the customer set a cache breakpoint at the end of each request and used the 5-minute cache lifetime.

Under that assumption, each request reads the previous request's prompt from the cache and writes the rest. Two cases write the whole prompt: an attempt's first request, and any request that starts more than 5 minutes after the one before it. If the startup's archive lookups leave gaps longer than 5 minutes, those requests fall into the second case.